Changing the look or delivery format of reports in Anthropic's Small Business plugin follows a sequence that begins with a playback of current settings and ends with an approved save. Between those two points, Claude is to capture the brand, preview it ahead of saving, and ask how the owner wants outputs delivered. These five steps, in that order, make up the plugin's brand-style skill.